A cleanup script at a company making a meeting-notes assistant lists keys in its cloud key vault that look idle and schedules them for removal. One is the key attached to the team's Claude workspace. The developer assumes Anthropic could restore things if the script got it wrong.

Anthropic couldn't. With customer-managed encryption keys (CMEK) on Claude Platform, the key lives in your key management service (KMS), and Anthropic keeps no copy. If you delete the key in your KMS, schedule it for deletion, or destroy its key material, Anthropic can't recover the data the key protects and can't undo the action.

The script should exclude that key. When the goal is only to cut off access for a while, disabling the key fits: it applies within 1 hour, and re-enabling it brings back access to the protected data.